The API Selection Guide in the team-chat skill of the partner-built Zoom plugin (anthropics/knowledge-work-plugins) uses an example task management app to show Zoom's two chat APIs working together. When a user creates a task, the Team Chat API, which posts as the authenticated user, produces a message that appears as "User created task #123". Reminders come from the bot through the Chatbot API, which supports interactive buttons, and read "Task #123 is due today [View] [Snooze]".